Raw audio in the Zoom Video SDK can be received either per user or mixed, and both forms arrive through the main event delegate, `IZoomVideoSDKDelegate`. An application that wants each user's audio separately overrides the callback that carries a user pointer next to the audio data, which the Zoom plugin's Linux architecture guide names `onOneWayAudioRawDataReceived`. For mixed audio, with only an `AudioRawData*` argument, the callback is `onMixedAudioRawDataReceived`.

```cpp
// Per-user audio
virtual void onOneWayAudioRawDataReceived(AudioRawData* data_, IZoomVideoSDKUser* pUser) override { }
// Mixed audio data
virtual void onMixedAudioRawDataReceived(AudioRawData* data_) override { }
```